**Q: When Claude signs in using 1Password, what does it actually learn? Could my password end up in its memory or on Anthropic's servers?**

With 1Password for Claude, Claude can see which login it used to complete the task. Three things stay invisible to it: your passwords, your one-time codes and the contents of your 1Password vault.

Because 1Password fills the login directly on the page, the password and any one-time code never enter Claude's context, Claude's memory or Anthropic's systems. This applies to the 1Password for Claude integration, which is in beta for paid plans (Pro, Max, Ultra, Team, Enterprise) in Claude Desktop on macOS and requires Claude in Chrome.